**My sync script got a 404 for a credential in our Claude Tag Bundle, so somebody deleted it, right? I was about to add it again.**

Hold off, because the credential may still exist. A credential's ID changes when a person replaces its secret in claude.ai. After that, the old ID returns `404` from the Claude Tag API (the beta for Claude Enterprise organizations) even though nothing was deleted.

To check, list the Bundle's credentials and look for an entry with the same name and hosts as the one your script was tracking. If you find a match, that is your credential under its new ID, and your script should use that ID from now on.